**Repository access with `/web-setup`**

`/web-setup` is the Claude Code CLI command that connects GitHub to cloud sessions using your GitHub CLI (`gh`) token. Sessions connected this way reach every repository that token can access. If a repository is missing, check in your shell whether your GitHub CLI login can see it:

```bash
gh repo view OWNER/REPO
```

Run `/web-setup` again if you have switched `gh` accounts since you connected.